Inside one toy company, a product-design group and a customer-support group each have a workspace, and both sit in a single Google Cloud project. The platform engineer assumed that separate workspaces would keep each group's job-running process out of the other's reach.

Workspaces do not draw that line for a Claude Managed Agents (beta) self-hosted worker on Claude Models on Google Cloud (Anthropic managed). The worker, the developer-written process that claims work and executes tools, needs `roles/claude.user` on the project. That role applies to all of the project's workspaces, so the design group's worker would be covered for the support workspace too.

Separation has to happen one level up. Each team that needs separate access gets its own Google Cloud project, and a separate project also means a separate Anthropic organization. The toy company ends up with two projects and two organizations.